The installation-settings endpoints of the Claude Enterprise Plugins API, under `/v1/organizations/plugins/{plugin_id}/installation_settings`, read and control who can use a plugin. They apply to organization-owned plugins only. Called with the ID of a member-owned plugin, they return `404`. A member-owned plugin has shares instead, which record who its owner has shared it with and are read-only in this API.